Getting an iOS app into a Zoom Video SDK session and cleanly out again takes five steps, only the first of which happens on the server. A backend issues a short-lived token; the app then starts the SDK and registers its delegates, joins using the user's identity plus that token, turns delegate events about participants and media into UI state, and performs explicit cleanup on leave or disconnect. This sequence is the primary implementation path given by the Zoom plugin's iOS Video SDK skill, in Anthropic's knowledge-work-plugins repository.